The Claude Platform on AWS comes with a caution for customers who hold an existing Bedrock private offer. Anthropic advises them to contact their Anthropic or AWS account executive before getting started, so that discounts are applied correctly. As Anthropic stated on May 11, 2026, discounts cannot be applied retroactively to usage incurred before a Claude Platform private offer is accepted.